Marco has rewritten the prompt of the agent behind a language-tutoring app. Before a teammate reviews the pull request, he wants to paste in exactly what would change on the live agent, without touching it.

The `--dry-run` flag of `ant apply` does this. `ant apply` is the `ant` CLI command (version 1.30.0 or later) that creates and updates Claude API resources from files. With the flag, it prints the detailed plan and then exits, leaving everything as it was:

```bash
ant apply --dry-run agents/tutor.md
```

The output is the same detailed view that answering `d` gives at the interactive approval prompt. A new resource is listed with its fields, and an update is shown as a field-by-field diff. After the review, Marco runs the command without `--dry-run` and approves the plan to make the change.